`ant auth login --workspace-id wrkspc_01...` signs Claude's `ant` CLI in to a specific workspace and skips the workspace picker in the browser. Without the flag, the first sign-in under a profile (the CLI's stored sign-in) asks you to select a workspace in the browser. Members of more than one Claude Console organization select the organization before the workspace.

```bash
ant auth login --workspace-id wrkspc_01...
```

Either way, the issued token is scoped to the selected workspace, and resources outside it aren't visible to the CLI.